A night-shift operator tells the maintenance lead that a lathe "started grinding and then stopped," and the lead wants help working out why. Before anyone has looked at it, she is tempted to log it as a bearing failure.

The breakdown-diagnosis skill in Anthropic's Claude for Manufacturing plugin starts more cautiously. Its first workflow step captures four things: the asset, the time it went down, the symptom as the technician describes it, and any fault codes the machine is showing. The instruction to Claude is to take the technician's own words and not to translate a symptom into a cause at capture. The record would therefore keep "started grinding and then stopped" as the symptom. Causes come in a later step, when the skill ranks candidates against sensor data, maintenance history, photos and the manufacturer's manual.